**Delete any old Secret: the final replacement step**

**Delete any old Secret** is the closing step when you replace a connect token for a Claude Enterprise MCP tunnel. It follows the Owner's revocation of the old token. In each cluster that received a new Secret for the new token, delete the Secret whose name you recorded from `tunnel.connectTokenSecret` while switching. The step applies only to clusters with a new Secret. Where a secrets tool writes the new token into the existing Secret, that Secret is kept and the pods are restarted through `tunnel.tokenVersion`.